Leo writes a launcher that starts Claude Code for an infrastructure group. He has the launcher declare which AWS credential variables belong together, hoping that requests from sandboxed commands get signed again with the real credentials. No re-signing happens.

The launcher supplies parent settings, which are settings a host process passes when it starts Claude Code, accepted on his managed fleet through `parentSettingsBehavior: "merge"`. Claude Code forwards the `awsPairs` part of parent-supplied `sandbox.credentials` restriction-only, and it never forwards a pair in a form that can re-sign.

One effect of his pair survives. If a pair names one of the conventional AWS variables, Claude Code replaces it with an inert entry that keeps the automatic pairing of `AWS_ACCESS_KEY_ID`, `AWS_SECRET_ACCESS_KEY`, and `AWS_SESSION_TOKEN` suppressed. Leo's launcher can thus suppress the automatic pairing, but it cannot set up a working one.